Diego, a people operations analyst at a retail chain, has two projects this quarter. He wants certain routine steps to start when a given event happens, and he wants a new figure displayed for his leadership team. He asks whether either can be approached from Claude.

The Deel plugin for Claude includes a pair of tools for each project:

```
add_workflow_trigger
add_workflow_actions
create_analytics_tile
get_analytics_metadata_by_entity_name
```

On the workflow side, `add_workflow_trigger` adds the trigger that starts a workflow and `add_workflow_actions` adds its actions. For analytics, `create_analytics_tile` creates a tile, and `get_analytics_metadata_by_entity_name` retrieves analytics metadata for a named entity. Deel's listing in the Claude marketplace says the plugin brings "your people data and workflows directly into Claude." Diego connects Claude to his company's Deel account through "Add to Claude" and makes his requests in natural language.